A nonprofit's volunteer is writing her first agent loop, a Python helper that updates the food bank's scheduling scripts with Claude Fable 5.1. She wants to know what to append, in what order, and when to stop, while nudging the model to request independent files together.

Each pass stores the assistant turn exactly as returned, thinking blocks included, and exits when the model has stopped for a reason other than calling tools. Otherwise it adds a user turn containing only the tool results, then a fresh turn-scoped system message, which the Claude API clears once a later user message exists:

```python
messages.append({"role": "assistant", "content": response.content})
if response.stop_reason != "tool_use":
    break
# build tool_results from the tool_use blocks
messages.append({"role": "user", "content": tool_results})
messages.append(
    {"role": "system", "content": BATCH_NUDGE, "clear_at": "next_user_message"}
)
```

`BATCH_NUDGE` holds her batching sentence. The `clear_at` message is in beta and needs `betas=["mid-conversation-system-clear-at-2026-08-21"]`.